Slides crowded with bullets are among the most common presentation problems. One fix is to specify a visual structure and what goes in each part: four blocks for four trends, each holding the trend name, its key metric or growth figure, and one sentence on why it matters. The result shows each trend name as a subheading, with its most important number and a concise description, in the template's colors and fonts. Claude for PowerPoint performs this conversion from a chat prompt.